When a Claude Code install on Windows fills the terminal with script text and nothing gets installed, only part of the command was run: the script was downloaded but never executed. In CMD this happens when `curl -fsSL https://claude.ai/install.cmd` lacks `-o`. The full line saves the file, runs it and removes it:

```batch
curl -fsSL https://claude.ai/install.cmd -o install.cmd && install.cmd && del install.cmd
```

For PowerShell, the same symptom comes from entering `irm https://claude.ai/install.ps1` alone. The complete form is `irm https://claude.ai/install.ps1 | iex`, and the missing piece was the pipe to `iex`.